AI Fluency is described in Claude Academy's AI Fluency for Students course as a journey of continuous learning and ethical development. The description appears among the key takeaways of Lesson 5, "Being the human in the loop." One of that lesson's learning goals fits the same idea: by the end, learners should be able to build a framework for continued growth in AI Fluency.